**Q: If I only want to change the below-level sheet, I figure Claude copies the shared material and edits a separate version for that tier. Is that how k12-lesson-differentiation handles it?**

No, Anthropic's k12-lesson-differentiation skill rules that out. A change aimed at one tier goes in that tier document's own blocks within `differentiation.json`, the set's baseline file, and never by forking shared content. The revision must also keep two things from the subject reference file. One is the R4 rules, which cover below-level scaffolds with a density cap. The other is the R7 fade pattern, from the rule on within-level progressive scaffolding. Content common to the documents stays in `shared` as a single copy.